A coding bootcamp instructor reviews dozens of student pull requests each week. She knows that a note attached to the exact line with the bug teaches more than a general remark at the bottom, and she wonders whether Anthropic aimed for that in Claude's reviews on GitHub.

The Claude Code Action analyzes PR changes and suggests improvements, and its beta roadmap, ROADMAP.md in anthropics/claude-code-action, planned an item named "Better code review behavior" on the path to `v1.0`. The item had two parts. One was support for inline comments on specific lines. The other was higher quality reviews with more actionable feedback. The first part matches the instructor's wish for line-level notes. Both were planned goals in a roadmap whose items were not necessarily in priority order.